**`pip install anthropic` for Foundry**

`pip install anthropic` installs the Anthropic Python SDK, and that command is also the installation step for using the SDK with Foundry. Once it has run, the Foundry client class can be imported directly from the `anthropic` package. That class, `AnthropicFoundry`, is the one to use with Foundry instead of `Anthropic`.

```bash
pip install anthropic
```

```python
from anthropic import AnthropicFoundry
```